**Q: Is it true there's a set of fields I can count on in Salesforce regardless of which object I'm reading?**

That is what the `salesforce-api` skill reference says (salesforce plugin, `anthropics/claude-tag-plugins` repository). It states that every sObject, meaning every Salesforce record type, has seven fields: `Id`, `CreatedDate`, `CreatedById`, `LastModifiedDate`, `LastModifiedById`, `SystemModstamp` and `IsDeleted`. They come in addition to object-specific fields such as `Industry` on `Account` or `StageName` on `Opportunity`. The `IsDeleted` field matters when choosing an endpoint, since `GET /queryAll` runs a query the way `GET /query` does but also includes soft-deleted records (`IsDeleted=true`) and archived ones.

```
SELECT Id, CreatedDate, LastModifiedDate, SystemModstamp, IsDeleted
FROM Account
```